**Q: I'm stuck on the Claude Code job in my GitLab pipeline. I assume Anthropic maintains this integration, so should I go to them for help?**

GitLab maintains the Claude Code GitLab CI/CD integration, and support for it goes through GitLab's issue tracker. The place to look is issue 573776 in the gitlab-org/gitlab project:

https://gitlab.com/gitlab-org/gitlab/-/issues/573776

Keep in mind that Claude Code for GitLab CI/CD is in beta, so features and functionality may evolve. When the integration gives you trouble, start with that GitLab issue.